**Setting a custom retention period (Claude Enterprise)**

A custom retention period sets how long Claude stores an Enterprise organization's chat and project data. Setting one takes three steps:

1. Log in to your Owner account on the Enterprise plan.
2. Set the desired retention period, with a minimum of 30 days.
3. Save the changes.

Saving immediately deletes any data that falls outside the new period, and deleted data cannot be recovered.